Test authoring, session management, and agent-orchestration workflows are the three kinds of work addressed by the skills in one Claude marketplace plugin on claude.com. Those skills come packaged with a connection from Claude to the hosted Functionize MCP server, and their purpose is to help Claude drive that server well. The plugin that combines the connection and the skills is named Functionize MCP.